`daemon.log` became more useful for diagnosing Claude Code background sessions that fail to start in version 2.1.333 (November 30, 2026). On macOS and Linux, the file began showing the start of the error. The same improvement covered a macOS case: when the failure is a folder refusal, Claude Code began pointing to Privacy & Security.